The Hostinger Connector plugin does more in Claude Code than deploy sites. With it, Claude can search for domains and register them, edit DNS records and DNS snapshots, and check build logs. These domain, DNS and log tasks run through Hostinger's remote MCP server, which the plugin connects Claude to, so the user stays in the coding environment.